**Seeing what Claude actually got back from a failed web fetch**

Claude Code's WebFetch tool can report a problem in a single line, for example `Too many requests right now`, `The site says this page doesn't exist`, `The site refused Claude's visit` or `Something went wrong on our side, not on the site's`. It can also show `The site may be down, or Claude can't read this page's format` or `The site's rules don't let Claude read this page`. To view the complete result delivered to Claude behind any of them, use the terminal shortcut `Ctrl+O`.